**When Anthropic hasn't approved External Storage**

External Storage, a Claude API beta feature in which Anthropic writes inference data to a bucket in the organization's own cloud account, needs approval from Anthropic. If it hasn't been approved for the organization, for the Workspace, or for the user profile in the case of storage bound to one through `user_profile_id`, a call to `POST /v1/organizations/external_storage` (sent with `anthropic-beta: efs-2026-10-01`) is rejected. Your Anthropic account team is who to contact. The response has HTTP status 400, and its `error.details.error_code` reads `grant_required`.